Harvey, the legal AI company, integrated Claude across its enterprise platform in under one month, according to Anthropic's case study on the company. The case study also reports an early reaction from users who tried the integration. "Initial feedback from beta testers has been quite strong," said Niko Grupen, who holds the title of Head of Applied AI at Harvey.